**A colleague told me Claude Fable 5.2 can't continue a paused response anywhere on Bedrock. True?**

That's wrong for Amazon Bedrock (bedrock-runtime). There, the Resumable Messages beta, which lets a long Messages API turn pause and continue in a later request with a resumption token, covers Claude Fable 5.2. The complete list has eleven models: Claude Fable 5.2, Claude Mythos 5.2, Claude Fable 5.1, Claude Mythos 5.1, Claude Fable 5, Claude Opus 5.5, Claude Opus 5, Claude Opus 4.8, Claude Sonnet 5.5, Claude Sonnet 5 and Claude Haiku 5.5.

Two limits apply on bedrock-runtime. Calls must go through InvokeModel, because Converse isn't supported, and the beta is not offered in AWS GovCloud.